**How the Compliance API records a Smart Report being started**

A Smart Report is an aggregate analysis of an organization's usage over a date range. It can optionally be scoped to one or more directory groups, to the values of a directory attribute, or to product surfaces. When someone triggers one, the Compliance API activity feed (`GET /v1/compliance/activities`) records a `claude_insights_report_triggered` activity. The required `report_id`, for example "insr_01HX...", names the report.

Two kinds of members can trigger a report. One is an organization admin. The other is a delegate, meaning a member the organization has allowed to run reports on a limited scope. The optional `requester_account_id` holds the member's ID, such as "user_01HX...", and the optional `admission_arm` tells how that member was admitted: `"admin"`, `"delegate"` or `"unspecified"`. Events recorded before either field existed do not have it set.

The remaining fields describe what the report covered, along three lines:

- **Population.** The optional `scope_kind` states what the population was scoped to, and takes one of `"attribute"`, `"groups"`, `"unspecified"` or `"whole_organization"`. Events that predate the field leave it unset.
- **Products.** The `products` array lists the product surfaces, for example "chat", "cc" (Claude Code) or "cowork". An empty array means that the report covers all products.
- **Time.** `start_date` is the first day of the range and `end_date` is the last, both as ISO 8601 dates. They appear when specified.

A trigger event with `admission_arm` set to `"admin"`, `scope_kind` set to `"whole_organization"` and an empty `products` array therefore describes an admin's report on every product across the entire organization.